Copying an API credential out of front-end JavaScript requires nothing more than access to the page that carries it. Once copied, the credential works for every action it is permitted to perform, whatever the page was built to do. An internal dashboard that summarizes support tickets with Claude has this weakness just as a public app would. For that reason, a TypeScript team using the Anthropic SDK should have the dashboard talk to its own back end and let that back end hold the key and call the Claude API.